**Which remote server and engine version ends up on an SSH host?**

An administrator tracking software on Linux SSH hosts may ask what decides the version of the Claude Code engine and the remote server found there. In a deployment of Claude Desktop on third-party (3P) made with the offline installer, one thing settles both: the version of Claude Desktop itself. With `disableAutoUpdates` set, moving hosts to newer versions of the two programs means distributing a new installer.